# How to prepare for a Claude Code session on a Free, Pro or Max account

A Claude Code session run with a Claude Free, Pro or Max account falls under the same consumer privacy protections as chats on those plans. These steps help you decide what to share.

1. **Check your choice about improving Claude.** Go to claude.ai/settings/data-privacy-controls and review your privacy and model improvement settings. They are yours to control, and you can change them whenever you like.

2. **Know what allowing it involves.** If you let your coding sessions help improve Claude, Anthropic implements several layers of protection for your privacy. One of them works on the content itself: sensitive data is filtered or obfuscated with tools and processes that come from Anthropic's work on privacy-preserving analysis tools (Clio).

3. **Look over the material before it enters the session.** Anthropic advises care with highly sensitive details even though these protections exist. Suppose you are about to paste a configuration file that contains a database password. Passwords and private login credentials are among the details Anthropic names, so consider replacing the value with a placeholder first.

4. **Give the other categories the same thought.** Anthropic also names confidential business or personal documents, health records or medical information, and financial information such as SSNs, credit card numbers and bank account details.

Keep one exception in mind throughout. Conversations that Anthropic's safety classifiers flag may still be used for internal trust and safety models, harmful content detection, policy enforcement or safety research.